**I found an Acme Insurance manual in the claude-cookbooks repo with claim deadlines listed by state. Can I treat those numbers as the real rules?**

No. The file `cost_optimization/assets/policy_manual.md` in Anthropic's claude-cookbooks GitHub repository is sample data, written as the auto claims adjudication manual of a made-up company called Acme Insurance. The deadlines belong to its closing part, Section 8, "Regulatory & Timeline Requirements," which holds a table of claims deadlines by state, clock management rules for when those deadlines start and how delays are handled, record retention periods, and complaint handling steps. Figures there, such as 40 days from proof of claim for a California accept-or-deny decision or 7 years of file retention after closure, are sample content rather than authoritative guidance.